Arjun is connecting an internal credential service to the Claude Code cloud sessions that run on his company's machines. The service must learn who created each session from something it can verify.

For Claude Code self-hosted environments (public beta, Team and Enterprise plans), the runner process sets `CLAUDE_CODE_SESSION_ACCESS_TOKEN` in the environment of the wrapper, the script it starts in place of the Claude Code binary. The value is the session JWT, prefixed `sk-ant-cc-`. Its `act` claim identifies the session creator and includes that person's email when the surface that created the session recorded it.

Two limits apply. The wrapper sees only the token as it was at spawn time, because refreshed tokens arrive over the child process's stdin. And behind a self-hosted Agent Proxy, the variable holds a token that works only through the proxy instead, unless the runner registers directly.